Priya is contributing a change to the S3 example adapter in the Claude Agent SDK for Python repository. She wants to check her edit on a train, with no AWS account and no bucket to point at.

She doesn't need one. The reference S3 adapter, `s3_session_store.py`, implements `SessionStore`, the SDK's protocol for mirroring session transcripts to a storage backend. Its unit tests mock S3 in-process with the `moto` library, so no real S3 service is involved.

From her checkout she installs the optional `[examples]` dependency group and runs the tests:

```bash
pip install -e '.[dev,examples]'
pytest tests/test_example_s3_session_store.py -v
```

The tests use `importorskip`, so without that group they skip instead of failing. The adapter itself is reference code for validating the interface. It is not packaged with the SDK and not maintained as production code.